A structural-engineering calculator set its output cap to a small number back when answers were a short paragraph. Now the team wants Claude Opus 5.6 to work through difficult load problems at `xhigh` effort, and nobody has revisited the cap.

They should raise it. Adaptive thinking, where Claude chooses for each request whether to think and for how long, has no token budget of its own. At `high` effort and higher (`high`, `xhigh` and `max`), Claude is more likely to use all of `max_tokens`, so the output limit needs room. At `max`, `max_tokens` is the only limit on thinking length. In the Python SDK:

```python
import anthropic

client = anthropic.Anthropic()

response = client.messages.create(
    model="claude-opus-5-6",
    max_tokens=16000,
    thinking={"type": "adaptive"},
    messages=[{"role": "user", "content": "Check this beam sizing."}],
)
```

Comparing `usage.output_tokens` with the limit shows how close requests come.